**`Kernel#system` is taken, so the prompt parameter has another spelling**

The word `system` already names a method in Ruby's `Kernel` module. An SDK that reused it unchanged would shadow that method, and Anthropic's Ruby SDK avoids this by appending an underscore. A developer who writes instructions for a Claude Managed Agents agent, in a call such as `client.beta.agents.create`, therefore types `system_:` as the keyword:

```ruby
system_: "You are a helpful coding assistant."
```